**SSH and native database protocols can't be added as connections**

A backend developer wants Claude to log in to a staging server from Slack and query its database directly. Claude reports that it can't reach the host over SSH, and the database attempt times out. She drafts a ticket asking her admin to open that access.

The ticket can't be fulfilled as written. In Claude Tag, Claude's Slack product, the proxy called Agent Proxy carries HTTP and HTTPS only. A protocol that isn't HTTP, such as SSH or a database's native wire protocol, can't cross the proxy to any host, so it isn't a connection an admin can add.

What she can check is whether the service exposes an HTTP API. If it does, she should ask her admin to add a connection for that API instead, then ask Claude to use the service by name or start a new thread.